# Worked example: one conversation across four Claude models

A Claude API client appends turns to a single history, never edits it, and uses one account throughout. It sends the preserved-thinking beta header, so `input_transformations` reports any `thinking` block left out. Each hop depends on whether the new model reads the earlier models' blocks.

**Turn 1, Claude Haiku 4.5.** The model writes block A.

**Turn 2, Claude Haiku 5.5.** Block A is read, since the step from Claude Haiku 4.5 to Claude Haiku 5.5 keeps reasoning. The model adds block B.

**Turn 3, Claude Fable 5.2.** Both blocks are used and `input_transformations` is `[]`. Claude Fable 5.2 and Claude Mythos 5.2 read one another, along with Claude Haiku 5.5, Claude Sonnet 5.5, Claude Opus 5.5, Claude Fable 5.1, Claude Mythos 5.1, Claude Opus 5, Claude Fable 5, Claude Mythos 5 and earlier Opus, Sonnet and Haiku models. Block C is added.

**Turn 4, Claude Opus 5.5.** Block C is dropped with `model_binding_mismatch`, because no earlier-released model reads Claude Fable 5.2's thinking. The status is 200 under either `"error"` or `"drop_block"` for `prefix_mismatch_behavior`. Block B survives: Claude Opus 5.5 is one of the models that read Claude Haiku 5.5, together with Claude Sonnet 5.5, Claude Fable 5.2, Claude Mythos 5.2, Claude Opus 5.6 and Claude Sonnet 5.6, and nobody else.

**Alternative turn 4.** Returning to Claude Haiku 5.5 would also drop block C with a 200, as it reads no Fable model. Claude Opus 5.6 is documented to read Claude Fable 5.2's blocks, though this is not yet observed directly, so routing there would keep C. Claude Sonnet 5.6 does not have Claude Fable 5.2 on its reading list.